Every few months a game studio hires a batch of narrative designers who prototype character dialogue with Claude. The producer asks each new hire into the studio's Anthropic organization by hand, and now and then an offer falls through after the invitation was sent. The tools programmer wants the onboarding script to take over.

Invites are a resource of the Admin API, the part of Claude Platform that manages the organization itself. They live at `/v1/organizations/invites`. The Python SDK (releases from August 26, 2026 on) exposes them as `client.beta.organization.invites`, with three methods that match the job: `create` makes an invite for a new hire, `list` shows the invites, and `delete` removes one whose offer fell through.

A shell-based onboarding script can use the `ant` CLI instead:

```bash
ant beta:organization:invites list
```

The same command group also has `ant beta:organization:invites create` and `ant beta:organization:invites delete`.